**Q: PHP backend, `$client->beta->messages->toolRunner(...)` already running against Claude Opus 5.6. Which argument makes it stream?**

None does. Streaming is not currently available with the PHP SDK's tool runner. The runner itself (beta) exists in PHP and handles the agentic loop of running tools, sending results back and keeping conversation state, but iterating it gives you whole messages:

```php
$runner = $client->beta->messages->toolRunner(
    maxTokens: 1024,
    messages: [
        ['role' => 'user', 'content' => 'Search for information about the climate of San Francisco.'],
    ],
    model: Model::CLAUDE_OPUS_5_6,
    tools: [$searchDocuments],
);

foreach ($runner as $message) {
    // $message->content holds this turn's content blocks
}
```

In this snippet `$searchDocuments` is a tool you defined beforehand. A tool runner that streams events is offered in the Python, TypeScript, C#, Go, Java and Ruby SDKs.